Shipping a change to a Claude-powered app is easier to decide with a measurement that actually runs and that the owner believes. An explanation of how evaluation works would not supply that measurement. For this reason, the deliverable of `/claude-api build-eval`, a `claude-api` skill command, is a runnable eval (inputs, a runner and a grading method) that could be used to make deploy decisions.